**A colleague insists tool search, compaction and code execution always cut Claude API costs. True?**

No, each pays only when the workload has the matching shape. Tool search needs tool schemas large enough to justify the search step. Context editing and compaction need loops long enough for bulky results to pile up. Code execution needs numeric work to do.

The worked example in Anthropic's cookbook had none of these: its schemas were too small, its loops too short, and it involved no numeric work. Most levers didn't earn a place there, and the ones that came closest on cost each gave back a correct answer. Expect most levers not to fit any given workload, and profile yours before choosing.